**Who is Atlassian, and what part does Claude play in its AI?**

Atlassian is a large software company based in Australia. It makes the tools that teams use to plan, build and ship work together: Jira, Confluence and more than 20 other products, with over 350,000 customers worldwide. Anthropic's case study of Atlassian says AI is now built into everything the company ships, and customers increasingly ask it to take on the real work itself. Of that work, Claude handles the most complex and long-running part. It does so on a platform that Atlassian built with Google Cloud.